**How many messages carry the outputs of simultaneous Claude tool calls?**

One. If a Claude Messages API response asks your program to run two tools, both outputs travel back together in a single user message, and the same holds for any larger number. Pairing is done by ID: every output copies the `id` of its requesting `tool_use` block into a field called `tool_use_id`. An output is wrapped in a `tool_result` block, shown here in Python, where `block` is the request and `result` is what the tool returned:

```python
{
    "type": "tool_result",
    "tool_use_id": block.id,
    "content": json.dumps(result),
}
```

Those blocks form a list, sent as `{"role": "user", "content": tool_results}`.